**tres-wallets-upload: no wallet input received**

The tres-wallets-upload skill, part of the TRES Finance plugin for Claude Code, offers two input methods for on-chain wallets: "Upload a file (CSV or Excel)" and "Enter manually in a table". If the user has supplied no file and typed no wallets, the skill tells Claude to prompt them to either upload a file or use the manual table.